**No grace period for files once a session is archived**

Counting on time to fetch files later is a mistake when you retire a session for good. A self-hosted Claude Managed Agents stack can remove the session's `/workspace` at its next check, and that check may happen immediately. Nor can the action be reversed. So complete every sandbox stop step and take a copy of the files before you archive a paused agent's session. If an administrator set the pause, the built-in roles reserve archiving for administrators.